**Q: How much would we save per token going from Claude Opus 4.7 to Opus 5.5, caching included?**

Every rate drops. Claude Opus 4.7 shares its prices with Claude Opus 5, 4.8, 4.6 and 4.5, while Claude Opus 5.5 shares a cheaper set with Claude Opus 5.6. In USD per MTok (million tokens):

| Category | Opus 5, 4.8, 4.7, 4.6, 4.5 | Opus 5.6, 5.5 |
| :--- | :--- | :--- |
| Base input | $5 | $4 |
| Output | $25 | $20 |
| 5-minute cache writes | $6.25 | $5 |
| 1-hour cache writes | $10 | $8 |
| Cache hits and refreshes | $0.50 | $0.20 |

Input, output and both kinds of prompt cache write fall by 20%. Cache hits fall by 60%, so workloads that read heavily from the prompt cache see the largest reduction.